**I tried Claude's web search for a stock research bot in early 2026 and wanted more from filings. Worth testing again?**

Yes, because the tool changed after your trial. On May 18, 2026, the web search tool on Claude Platform began returning richer SEC filing data. The update made it easier to ground answers in primary sources with citations, and three kinds of work were named as beneficiaries: financial research agents, earnings analysis, and due-diligence workflows. A stock research bot falls under the first of those. Rerun the filing-related queries from your earlier test and check the citations that come back with the results.